**Design note: modeling the Get RBAC Role response in a client**

*Scope.* This note covers a small client for `GET /v1/organizations/rbac_roles/{rbac_role_id}` in the Claude API. The endpoint is documented with the beta organization endpoints, is limited to Claude Enterprise organizations, and returns a `BetaRBACRole` object.

*Success shape.* The client's model starts from the example HTTP 200 body:

```json
{
  "id": "rbac_role_016J8xVtKpDq3Wy9ZmN2hR4s",
  "created_at": "2024-10-30T23:58:27.427722Z",
  "display_name": "Project Editor",
  "source": {
    "type": "built_in"
  },
  "type": "rbac_role",
  "updated_at": "2024-10-30T23:58:27.427722Z"
}
```

*Decisions.* The client parses `created_at` and `updated_at` as timestamps, following the form of `2024-10-30T23:58:27.427722Z`. It keeps `id` as a string, and the sample value begins with `rbac_role_`. It gives `source` a nested structure, because `source` is an object that holds a `type` field of its own. For the "Project Editor" role, that inner value is `"built_in"`, and the client stores it apart from the top-level `type`, which is `"rbac_role"`.

*Failure shape.* When a lookup fails, the client takes the endpoint's specific code from `error.details.error_code` in the response body. One such code is `rbac_role_not_found`, which comes with HTTP status 404, and the client passes it on to the caller by name. A separate generic path handles the Claude API's general HTTP errors, since any method, this one included, can return them.